**The breakout iteration cycle**

The iteration cycle for a breakout in Anthropic's Agent SDK workshop (`anthropics/agent-sdk-workshop`) has five steps:

1. Understand the scenario and the mock data.
2. Run the starting config to see the baseline.
3. Change one thing in `config.py`: add a sub-agent, tweak the prompt or remove a tool category.
4. Re-run and check whether the result got better or worse.
5. Repeat.

Most of your time should go to steps 3 and 4.